A wine-shop inventory agent appends a line of text with the current stock date each time it returns tool output to the model. On Claude Opus 5.5 this seldom caused trouble in the shop's testing, but on Claude Opus 5.6 some turns now fail with a 400 error.

The cause lies in the tool loop. A single Messages API response can call server tools and client tools (the tools whose results the application sends back) together. The reply to such a response must consist only of `tool_result` blocks, and anything else in it, including a short text note, makes the request return a 400 error.

Claude Opus 5.6 makes these combined calls more often than Claude Opus 5.5, which is why tool loops need checking during migration. The developer should remove the extra text from those replies and send `tool_result` blocks alone.